An engineer is shipping an infrastructure change that also starts logging which buttons users click. She assumes that backend plumbing never raises a question about user data.

The privacy category of the Eight-Category Launch Review Framework, in Anthropic's `product-legal` plugin (anthropics/claude-for-legal), is auto-skipped only when there are no data changes: pure UI, or pure infra without new logging. Her change adds logging, so the category applies.

Its key question is "New data collection, new purpose, or new sharing?" The check looks at what data is touched, whether it is new or existing, whether the current privacy policy covers the purpose, and whether any new third party sees it. The privacy regimes for the affected users' jurisdictions are researched before any conclusion that a new notice, consent or assessment is required. For common findings, the framework points to the PIA skill in the `privacy-legal` plugin.